**Q: Are Claude Code artifacts only useful to developers, or does Anthropic suggest anything for legal, privacy, security or finance people?**

Anthropic suggests an artifact, meaning a live web page built from a Claude Code session, for each of those roles. For legal and open source work, it proposes a license audit of every third-party dependency that flags copyleft, taken straight from the repo. Privacy teams could get a data-flow map of where personal data is collected, stored and logged across the code. The security idea is a set of findings that each link to the exact line of code, so the fix is unambiguous. For FinOps and platform finance, Anthropic suggests a map of cloud resources and cost drivers drawn from infrastructure-as-code such as Terraform.